Skill discovery from `.claude/skills` is how Claude Managed Agents picks up skills stored in a GitHub repository. Two conditions define it. The location is the `.claude/skills` directory at the root of the repository, and the timing is session start, meaning the moment a new run of the agent begins. A repository laid out this way supplies its skills to the session, with no upload of those skills.